**Briefing: why the work after launch dominates agent development, according to Cresta**

**Subject.** Conductor is Cresta's meta-agent, an agent that helps build other agents, in this case for customer experience. It runs on the Claude Agent SDK.

**The claim.** The Cresta team holds that getting an agent into production is the easy part. In its account, roughly 20% of the total effort goes into the first build, and the remaining 80% goes into the testing, optimization, and continuous improvement that come afterward. Anthropic's article on Conductor, published October 5, 2026, made a related point: for agents and meta-agents alike, the hardest part is often what comes after the initial build.

**The recommendation.** Design tooling around the iteration loop, not the launch. Conductor reflects this. It turns requirements and edge cases captured during the build phases into tests in its evaluation module, and after launch, production interactions, workflow outcomes, and feedback serve as signals for the next improvement.

**Background.** Conductor began as a tool for Cresta's own forward-deployed team. That team used it to find out which development tasks could become repeatable, where context mattered most, and what builders had to inspect along the way. Because it succeeded internally, the team gained the confidence to bring those capabilities to customers and partners.

**Who should take note.** Anthropic presented Cresta's approach as a reference point for teams whose products deploy custom agents more quickly than their engineers can hand-build them.